**Requests stopped before the month ended**

Late in a busy month, a flower delivery shop's order chatbot stops getting answers from Claude. Nobody at the company set a budget, yet spending was far above normal. The bot runs on Claude Models on Google Cloud (Anthropic managed).

One thing to check is the monthly spend cap. The Start, Build, and Scale usage tiers each carry one, and at the cap API usage pauses until the next month. The tier's cap is visible at `platform.claude.com/spending/spend-limits` in the Claude Console.

To raise the cap or restore access sooner, the developer clicks **Request higher limits** on the **Rate limits** page and states the need for a higher cap in **What are you building, and why do you need higher limits?**. Organizations with HIPAA readiness, zero data retention, or customer-managed encryption keys contact their Anthropic account representative or sales instead.